**Local Falcon: Measuring Visibility in AI Search and on Maps**

Local Falcon is a plugin listed in the Claude marketplace. It is an MCP server for the Local Falcon AI Visibility and local SEO platform, and it connects Claude to a user's Local Falcon account. Through that connection, the user can track how businesses appear in two kinds of places: AI search results and traditional map platforms.

Seven platforms are supported. Two of them are local search platforms, Google Maps and Apple Maps. The other five are AI search platforms: Google AI Overviews, Google AI Mode, ChatGPT, Gemini, and Grok.

According to its marketplace listing, the plugin offers 37 tools, which cover five areas of work:

1. AI visibility tracking
2. Geo-grid rank analysis
3. Competitor intelligence
4. Campaign management
5. Google Business Profile monitoring

The second area depends on the geo-grid scan. A geo-grid scan checks a business's visibility from dozens of surrounding coordinates simultaneously, so the result describes how the business appears from many points around it. The Local Falcon MCP server can run these scans, and it can also retrieve scan reports that come with AI-powered analysis. Its scan tools include `runLocalFalconScan`, `listLocalFalconScanReports`, `getLocalFalconReport`, and `listLocalFalconAutoScans`.